**Reading the sample for registering an AWS key, the request has no region, yet the response says `us-east-1`. Where did that come from, and should I be sending that `role_arn` too?**

The region was taken from the key's ARN. In the Claude API's Create External Key call (`POST /v1/organizations/external_keys`), `region` is optional for AWS keys and is derived from `kms_arn` when you omit it. The sample request sends only `type` and `kms_arn`, and the returned `provider_config` has four fields:

```json
"provider_config": {
  "kms_arn": "arn:aws:kms:us-east-1:111122223333:key/abcd1234-5678-90ab-cdef-000011112222",
  "type": "aws",
  "region": "us-east-1",
  "role_arn": "arn:aws:iam::111122223333:role/anthropic-cmek"
}
```

Don't copy `role_arn` into your request. As a request field it is deprecated and ignored, so leave it out.